A new Console Admin API key is what a linked Claude Console organization needs for reading its Compliance API activity once it has accepted the Enterprise Frontier Safeguards (EFS) and Enterprise Data Controls terms. The key is restricted to that organization and cannot read others under the same parent. Calling the Admin API's Get Compliance Settings endpoint with it returns `state.type` equal to `enabled`. Keys that predate the acceptance can fail with "Insufficient scope: Activity Feed" or "Key not restricted to the organization".